**Reading the `mcp-tunnel-setup` Job log on Helm**

`mcp-tunnel-setup` is the Job whose log shows why the setup component of a Claude Enterprise MCP tunnel failed on Helm:

```bash
kubectl -n mcp-tunnel logs job/mcp-tunnel-setup
```

Look for `init failed`, which carries the cause. When a status such as 401 follows `registering certificate`, apply the fix for that status. Then run setup again, unless that error's fix gives a different step. An install with another name uses that name in place of `mcp-tunnel`.